**`usage.fallback_credit` in `message_start` and `message_delta`**

`usage.fallback_credit` tells a caller how a fallback credit redemption turned out, and it comes with the `fallback-credit-2026-07-01` beta on Claude Platform. Its scope is the single response that contains it, not earlier or later retries. A streamed response delivers it twice: first in the `message_start` event, then in the final `message_delta` event.